Does the executor model learn that its advice ended early? With the Claude API's beta advisor tool it does: a truncation note is appended to the advice it sees. The executor is the model in the request's top-level `model` field, and the advice comes from the higher-intelligence advisor model. The note is added when the advisor's output for a call, counting thinking and text, hits the `max_tokens` cap in the `advisor_20260301` tool definition.